Developers seeking detailed documentation on Claude Sonnet 3.5 or on Claude Haiku 3.5 need the same file, since Anthropic covers the two models together. That file is a PDF served from www-cdn.anthropic.com, and it can be reached through the Model cards page in the Claude Platform documentation. The link there is titled Claude Haiku 3.5 and Sonnet 3.5 System Card.